A junior associate is asked to send a demand letter to a reseller misusing a client's brand. She can't remember whether the team normally starts gentler with resellers, or skips letters entirely in some cases. The cease-desist skill in the ip-legal plugin, from Anthropic's claude-for-legal repository, checks this before any drafting begins.

While calibrating to the enforcement posture, it reads three entries in the practice profile: `When we send a C&D`, `When we send a soft letter first` and `When we just file`. C&D means cease-and-desist. If the facts suggest a soft letter or a direct filing under the profile, the skill tells Claude to flag it first: "Per your enforcement posture, this pattern matches [soft letter / filing]. Do you still want a C&D, or would you prefer [alternative]?" The choice stays with her.